**My migration test for Claude Sonnet 5.6 just replays old Claude Sonnet 4.5 requests and looks for HTTP errors. Is a clean run enough?**

No, because one change produces no error at all. On Claude Sonnet 4.6, Sonnet 4.5, Sonnet 4 and Haiku 4.5, a Messages API request that omits the `thinking` field runs without thinking. The same request on Claude Sonnet 5.6 succeeds and runs with thinking.

A test that watches only for failed requests will pass while the behavior underneath has changed. Thinking takes time and uses output tokens, and responses can include thinking blocks that your parsing code must handle. Extend the test to inspect the content blocks and the stop reason. For code that ran without thinking, start at `low` effort and raise `max_tokens`.